**How to get skills into Claude's directory**

An author who has written skills for Claude and wants to share them through Claude's directory will find no submission type for skills alone. The connector route doesn't fit either, because a connector submission is an MCP server. The container that carries skills into the directory is a plugin, so the author bundles the skills in one and submits that plugin.